Picture a library of product tutorials that mixes written steps, photos, and clips, all of which must be searchable for an assistant built on Claude. Anthropic offers no embedding model, but Voyage AI by MongoDB has one that turns interleaved text, images, and videos into vectors of 256, 512, 1024 (default), or 2048 dimensions within a 32,000-token context. Billed as the first production-grade video embedding model, it is `voyage-multimodal-3.5`, and the method that calls it is `multimodal_embed()`, not `embed()`.